An IT procurement lead at a hospital group has three suppliers on a shortlist and a committee meeting on Thursday. She needs a comparison but has no wish to learn a query language to get one. The IDC Quanta connector, which links Claude to IDC's research library, works from ordinary wording. According to its listing in the Claude marketplace, a user asks Claude a question in plain language and gets back one of three things: a sourced answer, a vendor scorecard or a competitive brief. The topics it names are market sizing, vendor evaluation, competitive positioning and forecasts. Her task is vendor evaluation, so she types her question as she would say it aloud and asks for a vendor scorecard. The result draws only on IDC content she is entitled to.